Amara is working through the guided demo of Anthropic's Agent SDK workshop, a Python briefing agent built on the Claude Agent SDK. She flipped a switch in `config.py` and began adding print statements to figure out what was actually being handed to the model.

A built-in flag does this for her. From the repo root she runs:

```bash
./workshop demo --show-prompt
```

The command dumps the full assembled system context that the SDK built from her config: the prompt, the allowed tools, the sub-agent definitions (the worker agents the main agent can delegate to) and the hooks (callbacks the SDK fires on lifecycle events). It shows exactly what the model sees.

Amara runs it at each stage, first with every toggle `False`, then after enabling `ENABLE_TOOLS`, `ENABLE_SUBAGENTS` and `ENABLE_MEMORY` in turn, and watches the context grow.